**What does the Kane CLI Agent Tests plugin for Claude actually do?**

Kane CLI Agent Tests is a plugin in the Claude marketplace, listed at claude.com/marketplace/plugins/kane-cli-agent-tests, that gives a coding agent testing skills. Its listing describes a sequence of four jobs. Claude reads your repository, proposes what should be tested, writes the tests that you approve, and triages failures. The listing says that this triage happens "without weakening the checks." The approval step sits between the proposal and the writing, so the tests Claude produces are the ones you agreed to.